**`~/.claude/skills/.trash/` in Claude Code**

`~/.claude/skills/.trash/` is the directory to check when personal skills have disappeared in Claude Code. Personal skills are the skill folders you create in `~/.claude/skills/`. If those folders are gone, list the trash directory:

```bash
ls ~/.claude/skills/.trash/
```

Skill folders that Claude Code moved there sit inside a timestamped folder. A skill can be restored by moving its folder back into `~/.claude/skills/`, provided this happens before Claude Code deletes it.